**Retyping the address to get back to the last screen**

Whenever Mei, an admin at a game studio, wants to give her already registered proxy to another group, she reopens the dialog and retypes its address. It works, but she waits through the test again.

Claude Tag has a shorter path for a registered gateway. In the **Gateways** table on the **Federated agent access** page, Mei clicks **Add to bundle** in the gateway's row. If the gateway is already in a bundle, the action reads **Add to another bundle**. Either opens the dialog directly at the bundle step.

Her habit of re-entering the address in **Connect a gateway** reaches the same step, but unless she skips the check, the connection check runs again first. That run counts toward the check limit, and it doesn't change the result stored for the gateway.